To keep using Claude Code while a suspended Claude account is being sorted out, switch to a credential outside the hold. Two options exist: another Claude account, chosen through `/login`, or an API key not affected by the hold, set in the `ANTHROPIC_API_KEY` variable. Repeating the sign-in with the suspended account is wasted effort, because the restriction is attached to the account and not to the login. That is why `Your account is on hold` keeps appearing after a re-login.